Changing which sites Claude's browsers (the built-in browser in Claude Desktop and the Claude in Chrome extension) may use on a Team or Enterprise plan means editing the allowlist and blocklist, and these have two possible locations. An admin who can see **Browser access** in **Organization settings > Capabilities** selects **Manage site permissions** there. An admin with no **Browser access** entry goes to **Organization settings > Claude in Chrome** instead and looks for **Site permissions**.